**Design note: simulated backends in a Claude API customer service agent**

*Context.* The Claude Cookbook customer service agent recipe, published April 3, 2024, is a Python chatbot built on client-side tools. Under that arrangement Claude only requests a tool call, and functions written by the developer carry it out.

*Dependencies.* The environment is small. After `%pip install anthropic`, the code runs `import anthropic`, creates `client = anthropic.Client()` and sets `MODEL_NAME = "claude-opus-5-5"`. No database is involved at this stage.

*Decision.* With no real customer or order records available, the tool functions answer from synthetic data written into the code:

```python
def get_customer_info(customer_id):
    customers = {
        "C1": {"name": "John Doe", "email": "john@example.com", "phone": "123-456-7890"},
        "C2": {"name": "Jane Smith", "email": "jane@example.com", "phone": "987-654-3210"},
    }
    return customers.get(customer_id, "Customer not found")

def cancel_order(order_id):
    if order_id in ["O1", "O2"]:
        return True
    else:
        return False
```

*Missing records.* An unrecognised ID doesn't raise an error in any of the three functions. The customer lookup falls back to "Customer not found". The order lookup, `get_order_details`, does the same with "Order not found". Cancellation returns `True` for the known orders O1 and O2 and `False` for anything else.

*Boundary.* Tool requests reach these functions through `process_tool_call(tool_name, tool_input)`. It tests the name with if/elif and forwards the matching value, such as `tool_input["order_id"]` for `cancel_order`.

*Path to production.* The hard-coded dictionaries are placeholders. A real deployment would have the same functions interact with the company's actual customer database and order management system, so that a request to cancel order O1 reaches the system that holds the order.